# Decision guide: what to put in `allowed_callers`

A tool definition in the Claude API can say who may invoke the tool. With Programmatic Tool Calling (PTC), a beta capability in which Claude writes code that calls tools from the code execution environment, there are two possible callers: the model itself (`direct`) and code execution (`code_execution_20250825`). The values here are the ones in the Claude Cookbook PTC tutorial of November 24, 2025.

| Situation | Setting | Effect |
|---|---|---|
| The tool is not safe for programmatic or repeated execution | Leave `allowed_callers` out | The default applies: only the model can invoke it |
| The tool should be called from code that Claude writes | `["code_execution_20250825"]` | It is callable via code execution |
| Both routes should be open | `["direct", "code_execution_20250825"]` | The model and code execution can each invoke it |

**Start with safety.** Ask whether the tool can be executed by a program, many times over, without harm. If the answer is no, do not opt it in.

**Opting in is explicit and per tool.** Each tool that code execution should reach needs its own `allowed_callers` field. A definition lacking the field stays model-only and cannot be called from the code execution environment.

**Listing both callers raises a follow-up question.** When one tool has two routes, the application may want to know which was used. Every `tool_use` block has a `caller` field for that purpose. In Python, with `block` as a tool use block from the response content:

```python
caller_type = block.caller["type"]
if caller_type == "code_execution_20250825":
    print(f"[PTC] Tool called from code execution environment: {block.name}")
elif caller_type == "direct":
    print(f"[Direct] Tool called by model: {block.name}")
```